The Claude Managed Agents × CopilotKit finance assistant quickstart, part of the anthropics/claude-quickstarts repository, has its agent present numbers as interactive charts. When the agent wants to show figures, it renders a chart inline in the conversation itself. The chart types named in the quickstart's README are payoff timelines, growth projections, budget breakdowns and scenario comparisons.